**The GitHub CLI and a Claude Code watch**

The GitHub CLI, `gh`, is one of three things that a Claude Code watch on a GitHub pull request needs; the other two are `git commit` and `git push`. A watch is Claude's ongoing work on the pull request, which begins after the review by `/ship` or when you type `/steward`. `gh` has to be installed and signed in. The message `this gh is too old for a watch` means that the CLI needs an update: install version 2.63 or later, then type `/steward`.